Plain HTTP, a port such as 8443, or a hostname that resolves only inside your network rules out an address as a receiver for Claude Managed Agents (beta) webhooks. The requirement is HTTPS on port 443 with a publicly resolvable hostname. A qualifying endpoint gets only the `data.type` values on its subscription list, and it is tied to a single workspace, the one selected in the workspace picker. You set all of this up in the Claude Console on the Webhooks page, at `platform.claude.com/settings/webhooks?workspace=default`.